Approval of a Claude Managed Agents tool call does not have to come from the process that is currently showing the prompt. A different client, or a previous run of that process, may have answered, and an allow from them closes the prompt that was still waiting. This follows from how the Python reference custom tool loop decides: the earliest processed `user.tool_confirmation` event for the call settles it, regardless of sender.